**How many examples to use**

Anthropic's prompting guide recommends three to five examples in a Claude prompt. Each example pairs a message that Claude might need to answer with the reply you'd want back. A single example carries a risk, because Claude might copy it too closely. A coffee company drafting review replies on Claude Platform stayed within the recommended range by adding four of its roaster's replies to the prompt.